**Worked example: matching an engineer's tasks to the Steadybit plugin**

Consider an engineer who is responsible for a service and who finds the Steadybit plugin at claude.com/marketplace/plugins/steadybit, its page in the Claude marketplace. The engineer has four tasks in mind and compares each one with what the listing promises.

1. *See what is there.* The engineer first wants an overview, and the listing says that the plugin lets users explore their systems.
2. *Judge the service.* Next comes the question of how dependable the service is. Assessing service reliability is the second capability listed.
3. *Test it.* The engineer then wants a chaos experiment, which the listing says users can both design and run.
4. *Understand the result.* Once the experiment has run, the engineer needs an account of it, and explaining experiment runs in Steadybit is the last capability named.

All four tasks fall within the description of a single component. Of the plugin's two components, get-started and steadybit, it is steadybit that the listing describes as exploring a system under test, assessing service reliability, designing and running chaos experiments, and explaining experiment runs. It does this work by using the Steadybit MCP server, and the listing notes that it covers, among other topics, the order of tool calls, meaning the sequence in which tools are called.